Before opening week, a ski resort needs a Claude-written blurb for every trail on its map app. Its Java developer has never sent work in bulk and can't tell where the trail ID goes and where the prompt goes.

A Message Batches API submission in the Java SDK is three builders, one inside another. The outermost, `BatchCreateParams.builder()`, collects requests through `addRequest(...)`. The middle one, `BatchCreateParams.Request.builder()`, holds the custom ID that identifies the result later. The innermost, `BatchCreateParams.Request.Params.builder()`, carries the model, token limit and prompt.

```java
MessageBatch batch = client.messages().batches().create(BatchCreateParams.builder()
    .addRequest(BatchCreateParams.Request.builder()
        .customId("trail-north-bowl")
        .params(BatchCreateParams.Request.Params.builder()
            .model("claude-opus-5-6")
            .maxTokens(16000L)
            .addUserMessage("Describe the North Bowl trail for intermediate skiers")
            .build())
        .build())
    .build());
```

`create(...)` returns a `MessageBatch`, and `batch.id()` is the handle for checking progress and reading results.